**Simplest curl to list compliance review notices?**

This calls the List Review Notices endpoint of the Claude API's beta Compliance API with no filters:

```bash
curl https://api.anthropic.com/v1/compliance/review/notices \
    -H 'anthropic-version: 2026-10-21' \
    -H "Authorization: Bearer $ANTHROPIC_API_KEY"
```

Set `ANTHROPIC_API_KEY` to an Admin API key with the `read:compliance_review_cases` scope, which is sent as a bearer token in the `Authorization` header. With no query parameters, you get the first page of up to 20 notices, newest first. The JSON response has a `data` array of notices and a `next_page` cursor, which is null on the last page. Notices naming any case your key can't read are omitted.